**An agent re-reads a file or reports a value it no longer has**

Suppose a long-running agent looked up a figure many turns ago and that tool result has since been removed from context. Claude Sonnet 5.6 might retrieve it a second time, because it received no notice of the removal, unlike Claude 5.5 and earlier models. It can also invent the missing figure, as Claude Sonnet 5.5 can. Test that the agent retains whatever results later steps depend on. The feature responsible is the Messages API's context-editing strategy `clear_tool_uses_20250919`, which clears old tool results.